The file server logs puzzle a systems administrator: the same unchanged skill files are fetched again and again, apparently each time someone types `/` in Claude's pane in Outlook.

His organization deploys Claude for M365 through a third-party platform, with a bootstrap endpoint returning a `skills` array. His `url` entries have no `sha256`, so a pane downloads each file whenever it loads the array, including every time a user opens a list of skills. The fix is to add `sha256`, the file's SHA-256 written as 64 hexadecimal characters:

```json
{
  "name": "meeting-recap",
  "description": "Formats meeting recaps.",
  "url": "https://skills.example.com/meeting-recap.zip",
  "sha256": "<64 hexadecimal characters>"
}
```

A pane that holds a copy then downloads the file again only when the `sha256` changes. The value must be accurate, because the add-in refuses a downloaded file that doesn't match it.